**Ask one question before requesting a registry**

A public library's developer, preparing to connect the catalog server to Claude Enterprise through the city's outbound gateway, has started filing requests for a container registry and a copy of a root certificate. She hasn't yet asked whether the gateway decrypts traffic.

That answer determines the workload for an MCP tunnel. If the forward proxy doesn't intercept TLS, there are just three steps: set the forward proxy's address, configure the forward proxy, and continue the deployment.

The longer list applies when building images for TLS interception:

- Docker
- cosign 3 or later
- a container registry
- a chosen certificate option
- the network team's copy of the forward proxy's root certificate authority (CA) certificate

Either way, the forward proxy has to allow the stack's connections to Anthropic, and other outbound traffic such as image pulls needs its own path.